**Q: `/code-review` used to list lots of small stuff, and now on Opus 5.5 it gives me a much shorter list. Where did the minor findings go? I run it through the TypeScript Agent SDK.**

They are hidden by default under certain conditions. Version 0.3.352 of the Claude Agent SDK for TypeScript changed `/code-review`, on Opus 5.5 and Fable below max effort, to look for missed bugs and to hide minor findings.

Two flags show them:

```
/code-review --include-nits
/code-review --include-pre-existing
```

The change was tied to those two models, Opus 5.5 and Fable, and to effort levels below max.